Two Slack identifiers tell the Anthropic Terraform provider which channel to set up for Claude Tag. One begins with `T`, such as `T0123ABCD`, and identifies the workspace containing the channel. The other begins with `C` or `G`, such as `C0456EFGH`, and identifies the channel. These are the required strings `workspace_id` and `channel_id` in the `slack` attribute of `anthropic_beta_claude_tag_slack_channel`, and changing `slack` replaces the resource.

```terraform
resource "anthropic_beta_claude_tag_slack_channel" "example_beta_claude_tag_slack_channel" {
  slack = {
    channel_id   = "C0456EFGH"
    workspace_id = "T0123ABCD"
  }
  settings = {
    enabled = true
  }
}
```